MCP tunnels are available in Claude Enterprise and in research preview on Claude Platform. In either product, a tunnel is what gives Claude a path to a Model Context Protocol (MCP) server inside a private network. The Claude Platform preview covers apps and agents built with the Messages API or Managed Agents, and you request access to it. The Claude Enterprise offering covers members working in claude.ai.